Every day for a week, a fitness-class app's team channel receives the same notice about one security sign-off, and people have started muting it. The timestamps agree with the log; only the sign-off's condition has shifted.

The Compliance API's Security posture check calls this Expected. The response's `attested_at` equals the `created_at` of the newest stored `attested`, `changed`, or `renewed` activity, but `state` is `review_due`, `check_passing`, or `setting_changed`. An attestation in any of those three states is not in effect.

The job should act once on each new state and should not wait for an Activity Feed activity first. It therefore remembers which states it has already reported for the control. A move from `review_due` to `setting_changed` earns a new notice, while a second day of `review_due` does not. A return to `in_force` resets that memory, so a later `review_due` is reported again.